When Claude declines a request in a game studio's dialogue-writing tool, the tool resends the identical request to a model that one of the programmers picked by hand. Nobody has checked whether that model is a valid choice or whether the request should be edited first.

Claude Platform calls the models that can take over a refused request fallback models. The "Fallback models" page of the "Refusals and fallback reference" answers both of the studio's open questions: which models can take over, and what to change in the request when they do. The programmer should compare the hand-picked model against the ones documented there. Next, she should apply the request changes specified for a takeover, and stop assuming that an unmodified copy of the original request is correct.